# Checklist for the first live run of a Claude Managed Agents integration

Work through these items in order. An agent is the reusable configuration of tools, skills, model and system prompt; an environment is the reusable sandbox configuration; a session is one run.

**Setup**

- [ ] The agent and the environment are written as definition files and kept under version control, for example `agents/triage.md` and `environments/triage.yaml`.
- [ ] The files have been synced with `ant apply` (`ant` 2.18.0 or later), naming each file instead of `.` or a directory:

```sh
ant apply --dry-run -v agents/triage.md environments/triage.yaml
ant apply agents/triage.md environments/triage.yaml
```

- [ ] `claude-lock.json` now holds the agent and environment IDs and sits beside the files. Without it, the next `ant apply` creates duplicates.

**Session creation**

- [ ] The code handles failure at `sessions.create()`. Resources are resolved during this call, so a broken file or repository mount is reported here, ahead of any token use.
- [ ] Nothing in the code treats a successful creation as proof that the sandbox is up. Creation does not itself provision the sandbox.

**Start of work**

- [ ] The event stream is opened right after the session is created.
- [ ] The kickoff event (`user.define_outcome` or `user.message`, one of them and never both) is sent only once that stream is open.

A reviewer should be able to point to three steps in the runtime code and see them in this sequence: create, open the stream, send the kickoff.